**Could a federation rule be live in a workspace that appears nowhere in my Terraform code?**

Yes. When someone enables the rule in another workspace outside Terraform, the Anthropic Terraform provider does nothing about it. The rule stays enabled there, and a plain `terraform plan` reports no changes. A refresh-only plan reveals it:

```bash
terraform plan -refresh-only
```

The added workspace appears in the rule's `workspace_ids` attribute. Run this before your next `terraform apply`, because that apply saves the new list in state, and no plan after it shows the change. If the rule has `applies_to_all_workspaces` set to `true`, it's already enabled in every workspace, so the outside change only edits the list.